**Price overrides and long prompts on a Claude apps gateway**

*We have a `pricing.overrides` row for Claude Haiku 5.5. I assumed the long-prompt list rate still kicks in on top of it. Right?*

No. On a Claude apps gateway, a `pricing.overrides` row that matches a request takes priority over list price when the usage meter prices that request. The row's rates apply at any prompt length, so the higher list rate that Claude Haiku 5.5 has for prompts over a token threshold isn't used. The exception is a row that sets `long_prompt`; its rates don't simply apply at every length. Override rows require v2.1.227 or later. When no row matches, a gateway server on Claude Code v2.1.293 or later prices an over-threshold Haiku 5.5 request entirely at the higher list rate.